After an update to the desktop app, the helpdesk at a university research institute hears that Claude no longer seems to remember anything. The admin is puzzled, since she never set out to switch that off. Months earlier, though, she had blocked an MCP server that happened to be named memory.

The institute uses Claude Desktop on third-party (3P), where inference goes through a provider the organization configures. To block the server, she had put `mcp__memory` in `disabledBuiltinTools`. Anthropic's Dec 10, 2026 announcement gave that same entry a second effect: in version 19.9903.0 and later, it is how admins turn off Claude's memory outside Code. An existing entry that was added to block an MCP server named memory now turns off Claude's memory outside Code too. She looks in `disabledBuiltinTools`, finds `mcp__memory` there, and has her explanation.